**Self-test: true or false on raw schemas for Claude structured outputs**

Structured outputs make Claude's response follow a JSON schema sent with the request. Judge each statement, then read the answer.

**1. A schema copied from an OpenAPI spec can keep `nullable`.**
False. `nullable` belongs to OpenAPI and not to JSON Schema, and keywords from outside JSON Schema should be removed before sending.

**2. In Python, unsupported constraints have to be rewritten by hand.**
False. Passing the schema through `transform_schema()` from the `anthropic` package moves them into field descriptions, and the result can still be edited.

**3. The TypeScript SDK can infer a result type from a plain schema.**
True for an inline schema marked `as const`:

```typescript
import { jsonSchemaOutputFormat } from "@anthropic-ai/sdk/helpers/json-schema";

const format = jsonSchemaOutputFormat({
  type: "object",
  properties: { title: { type: "string" } },
  required: ["title"],
  additionalProperties: false
} as const);
```

With `output_config: { format }` passed to `client.messages.parse()` beside `model`, `max_tokens` and `messages`, `response.parsed_output` is typed `{ title: string } | null`.

**4. The `ant` CLI can take the request as YAML.**
True. `ant messages create <<'YAML'` reads a body with `model`, `max_tokens`, `messages` and `output_config`, whose `format` has `type: json_schema` and the `schema`.

**5. A CI job should call the Messages API with the token from a CLI sign-in.**
False. A workload uses a Workload Identity Federation token. The sign-in token suits a developer's own cURL call, sent as `-H "Authorization: Bearer $(ant auth print-credentials --access-token)"` along with `content-type: application/json` and `anthropic-version: 2026-10-21`. A Developer API key can be sent in place of the token.